Click-to-comment is what the playground skill's code map template, in Anthropic's Playground plugin, calls "the key differentiator for code maps." Clicking a node on the architecture diagram opens a modal showing the component name, its file path and a textarea. Saving puts the comment in the comments list and gives the node a colored border. The sidebar shows each comment with its component name, a preview and a delete button. Deleting a comment removes it from the list, updates the node's appearance and regenerates the prompt.